**Decision guide: AES or RSA for a Claude CMEK key in Azure Key Vault**

Claude Platform and Claude Enterprise accept three Azure Key Vault key types as a customer-managed encryption key (CMEK). The vault's `sku` and whether a CMEK key is already in use decide among them.

| Key type | Flags | Vault `sku` |
| --- | --- | --- |
| AES, hardware-protected | `--kty oct-HSM --size 256` | Premium |
| RSA, hardware-protected | `--kty RSA-HSM --size 3072` | Premium |
| RSA, software-protected | `--kty RSA --size 3072` | Standard or Premium |

**A new key in a Premium vault.** Choose 256-bit AES, which Anthropic strongly recommends for every new key. Both RSA types also work there, at 3072 bits or larger.

**A new key in a Standard vault.** Software-protected `RSA` of at least 3072 bits is the only option.

**An RSA key that already serves CMEK.** Do not add an AES version to it. Moving an existing key to AES isn't currently supported.

Whichever row applies, the rest of the creation command is unchanged. This version makes a software-protected RSA key:

```bash
az keyvault key create \
  --vault-name <your-vault-name> \
  --name <your-key-name> \
  --kty RSA --size 3072 \
  --ops wrapKey unwrapKey \
  --tags anthropic-org-<ORGANIZATION_UUID>=true
```

The `--ops` flag confines the key to wrapping and unwrapping, and `--tags` adds the organization tag, built from the lowercase Anthropic organization UUID without `org_`.

Pick `--name` with care. It must be a name that no other key in the vault has, since a repeated name produces a new version of the existing key and not a separate key. Running the AES form of the command with the name of an RSA CMEK key would therefore add the AES version that you are meant to avoid.